**Why GET and DELETE on `/mcp` return 405 in the quickstart server**

An HTTP 405 carrying JSON-RPC error -32000 is what the stateless JavaScript server in Claude's MCP quickstart sends for a GET or DELETE to `/mcp`:

```js
const notAllowed = (req, res) => res.status(405).json({ jsonrpc: '2.0', error: { code: -32000, message: 'Method not allowed.' }, id: null });
app.get('/mcp', notAllowed);
app.delete('/mcp', notAllowed);
```

MCP requests go through POST instead. The `app.post('/mcp', ...)` route makes a new server and transport from the MCP TypeScript SDK per request, registers `res.on('close', () => { transport.close(); server.close(); })` for cleanup, and then awaits `server.connect(transport)` followed by `transport.handleRequest(req, res, req.body)`.